**Q: We're new to this. If we want Claude to follow our clinic's own policies, do we have to design every workflow from nothing?**

Not from nothing. Anthropic offers sample skills for Claude in healthcare, and its healthcare solutions page describes them as a starting point for customizing workflows. The idea is that an organization takes a sample skill and adapts it with its own policies, its own data and its own use cases. Anthropic mentions these skills together with Claude's healthcare connections, such as the CMS Coverage Database, ICD-10, the NPI Registry and PubMed, as part of what makes Claude suited to healthcare work.